**Q: We have employees in several states. When log-leave works out how much leave someone is entitled to, my understanding is that it pulls from our plugin configuration. Correct?**

That's correct. The first instruction in the log-leave skill, from the `employment-legal` plugin in Anthropic's claude-for-legal repository, has Claude read the plugin's configuration file, specifically its jurisdiction table and its Systems section:

```
~/.claude/plugins/config/claude-for-legal/employment-legal/CLAUDE.md
```

After gathering the details of the leave, Claude is told to go back to that jurisdiction table and look up the applicable leave entitlement, expressed in hours or weeks, for that leave type in the employee's jurisdiction. This is why the skill asks which state the employee works in: the state determines which rules apply.